**My transcript viewer for Claude Managed Agents pairs each tool call with the next event in the list. With async tools on, the pairs are scrambled. How should I link them?**

Link them by ID. Async tools, part of the Managed Agents beta, let the agent keep working and answering messages while a call is open, so other events can land between a call's event and its result event. One possible order, with status events omitted and `E1` as the ID of the call's event:

```text
agent.custom_tool_use      E1, deploy
user.message               "While that runs, draft the release note."
agent.message              the draft
user.custom_tool_result    E1
```

Here two messages separate the call from its result. Position tells you nothing reliable, so have the viewer look up `E1` when the result arrives.